An office coffee subscription company wants Claude to help its account executives, and the developer's first draft is a single folder of instructions titled "everything sales." It mixes report layouts, pipeline lookups and customer record updates.

Agent Skills, which are directories holding a `SKILL.md` file and any bundled files, are the feature for packaging this know-how. The enterprise guidance recommends starting in the opposite direction: with narrow Skills, each tied to one workflow, rather than broad multipurpose ones. The draft would split into three:

- `formatting-sales-reports`
- `querying-pipeline-data`
- `updating-crm-records`

Consolidation comes afterward. As patterns emerge across the organization, related Skills are consolidated into role-based bundles. The developer ships the three small Skills now and revisits the grouping later, merging them only if evaluations of the merged Skill confirm equivalent performance.